**`CreateNetworkConnectionHelper` and `RegisterNetworkConnectionHandler`**

`CreateNetworkConnectionHelper(&networkHelper)` gives a Zoom Windows Meeting SDK app an `INetworkConnectionHelper*`, and `RegisterNetworkConnectionHandler` on that pointer installs the app's proxy handler. In the Zoom plugin's example, `MyNetworkHandler` is a subclass of `INetworkConnectionHandler` whose `onProxyDetectComplete` callback sets `g_proxyDetected` to true. After registering, the code keeps pumping Windows messages and sleeps 100 milliseconds on each pass until that flag changes.

```cpp
INetworkConnectionHelper* networkHelper = nullptr;
CreateNetworkConnectionHelper(&networkHelper);

if (networkHelper) {
    networkHelper->RegisterNetworkConnectionHandler(new MyNetworkHandler());
    
    // Wait for onProxyDetectComplete callback
    while (!g_proxyDetected) {
        MSG msg;
        while (PeekMessage(&msg, NULL, 0, 0, PM_REMOVE)) {
            TranslateMessage(&msg);
            DispatchMessage(&msg);
        }
        std::this_thread::sleep_for(std::chrono::milliseconds(100));
    }
    
    return true;
}
return false;
```